Activity Feed events record writes made through the Plugins API, and a Claude Enterprise organization queries them through the Compliance API Activity Feed. Examples include `claude_plugin_created`, `claude_plugin_version_created`, and `claude_plugin_served_version_updated`. A write made with an API key is attributed to an `api_actor` that carries the key's `apikey_` ID. If a write changes no field or setting, nothing is recorded.